A speechwriting service offers two modes: live drafting on screen and a finished draft by email. Its developer wonders what happens to half-written text when the first model declines in the middle.

Under server-side fallback on the Claude API (beta, header `server-side-fallback-2026-07-01`), the answer depends on streaming.

For the emailed, non-streaming draft, the first model's partial output is left out of `content`. The `fallback` blocks come first, and the fallback model starts without the earlier text. The omitted output is still billed and shows in `usage.iterations`.

For live drafting, the retry continues on the same stream and nothing already received is withdrawn. The fallback model carries on from the first model's `text` blocks only. Other blocks remain in `content`, but it doesn't read them.

If a request enables Resumable Messages, different rules decide which blocks stay in `content`.